A design lead at a small fintech startup covers many jobs in one week. Marcus critiques mockups on Monday, rewrites button labels on Tuesday, checks screens for accessibility midweek, and prepares specs for engineers on Friday. He has been writing a fresh prompt for Claude for each chore.

The Design plugin for Claude is made to accelerate this range of design workflows. It covers critique, design system management, UX writing, accessibility audits, research synthesis and dev handoff, reaching from exploration to pixel-perfect specs. Marcus adds the plugin and works from the skills it ships with, such as `/design-handoff`, which generates developer handoff specs from a design. He can treat each plugin skill as a starting point and customize it with his own practices. Where an admin manages plugins, the Design plugin may not be available to him yet.